A pull request may pick up review comments or fail CI at any point, and checking it repeatedly on an interval is one way for Claude Code to react to those changes. That repetition can live in the cloud as a routine created with `/schedule`. It can also run locally on the user's machine, where it halts once the computer is switched off. The local option is the `/loop` command:

```
/loop 5m check my PR, address review comments, and fix failing CI
```